**MCP App view never starts: invalid params from `ui/initialize`**

When a view of an MCP App fails to start in Claude and `app.connect()` rejects after `ui/initialize` returns an invalid params error, check the display modes that the view's script declares. Listing a mode unknown to the MCP Apps SDK, with `sidebar` as one example, causes this failure. The SDK knows `inline`, `fullscreen`, and `pip`. Correct the value in `availableDisplayModes`, found in the second argument of the `App` constructor. A view that works in the conversation and in the side panel declares:

```js
{ availableDisplayModes: ["inline", "fullscreen"] }
```